# Decision guide: which session feature fits your Claude Agent SDK app?

A session in the Claude Agent SDK is the stored conversation history of an agent run. Work through these questions to pick how your Python or TypeScript app should handle it.

**Is there only one prompt, with no follow-up?** Call `query()` once and stop there. You manage sessions only when multiple prompts should share context.

**Is it a back-and-forth chat inside one process?** In Python, use `ClaudeSDKClient`. In TypeScript, set `continue: true`. Either way the SDK tracks the session across calls and you never handle an ID.

**Did the process restart, and you want the latest conversation back?** Set `continue_conversation=True` in Python or `continue: true` in TypeScript. The SDK reopens the most recent session in the directory, again with no ID.

**Do you hold several sessions, or need an older one?** Capture the session ID and pass it to `resume`. This is required for a multi-user app with one session per user, and for any session that is not the most recent.

**Should the task leave no local transcript?** In TypeScript, set the `persistSession` option to `false`. In Python, set the `CLAUDE_CODE_SKIP_PROMPT_HISTORY` variable to `1` in the `env` option. Two consequences follow: the session can no longer be resumed, and some session files are still saved to disk.

**Do you need to undo edits the agent made to files?** None of the session options does that, because a session preserves the conversation and not the filesystem. File checkpointing is the feature for taking a snapshot of file changes and reverting them.